**What a tool-free summary request cost**

About $0.028 in `total_cost_usd` covered the conversation summary that `claude-sonnet-4-6` produced after a Docker restart in the Claude Cookbook's "Hosting your agent" notebook, dated May 22, 2026. The Python Claude Agent SDK research agent called no tools for it, consuming 7,108 input tokens and generating 447 output tokens in a single turn. The two earlier prompts had triggered web searches and took three turns apiece. The result field recording that 1 versus 3 was `num_turns`.